**Q: Which Claude Code shortcuts work app-wide? Also, I pressed Ctrl+D once and it didn't quit.**

App-wide shortcuts belong to the `Global` keybinding context, which applies everywhere in Claude Code. Its app actions include:

- `app:interrupt` (Ctrl+C) cancels the current operation.
- `app:exit` (Ctrl+D) exits Claude Code.
- `app:redraw` forces a terminal redraw and has no default key.
- `app:toggleTranscript` (Ctrl+O) toggles the verbose transcript.
- `app:openArtifact` (Ctrl+]) reopens the session's most recent artifact.

A single Ctrl+D doesn't exit because `app:exit` needs confirmation: press it twice within 800ms. In most dialogs, pressing Ctrl+C or Ctrl+D twice closes the dialog instead of exiting. Those two keys are reserved and can't be rebound. To use `app:redraw`, give it a key in a `Global` block of `~/.claude/keybindings.json`.